An AI agent that holds its own identity and credentials, keeps a shared memory, and draws on shared context has all three capabilities that matter for working with a whole team. Claude Academy's course Building Effective Human-Agent Teams calls an agent with this set a multiplayer agent. The course contrasts it with a single-player agent, which serves as an extension of one person.